Noor is building a branded overlay that appears on a presenter's video in Zoom. Sometimes the logo shows up and sometimes it doesn't, and the failures cluster right after the overlay starts.

The zoom-apps-sdk skill in the Zoom plugin (anthropics/knowledge-work-plugins) describes this as a quirk of camera mode, the Layers API mode that renders virtual camera overlays. Camera mode uses CEF, and CEF initialization takes time. Draw calls such as `drawImage` or `drawWebView` may fail if the app makes them too early.

The skill's recommendation is to retry with exponential backoff: when a draw call fails, wait and try again, making each wait longer than the last. Noor can find camera mode rendering in `examples/layers-camera.md` and the drawing methods in `references/layers-api.md`.